**`match` scope in an AWS federation rule**

In Workload Identity Federation (WIF) for the Claude API, a federation rule maps an AWS workload's identity token to an Anthropic service account, and its `match` block sets which tokens qualify. Lock that block to the narrowest scope that fits the workload. The following value is a warning case:

```json
"subject_prefix": "arn:aws:iam::123456789012:role/*"
```

It matches every IAM role in account `123456789012`. Any principal that can assume any one of those roles can then obtain a federated Anthropic token.